# How to Get Daily Teaching Coaching from Claude for Teachers

Claude for Teachers, Anthropic's product that is free for verified US K-12 educators, can analyze your teaching and coach you from each day's lesson. The coaching recurs on a schedule you choose. The steps below follow "Every Day at Four", a workflow in which an elementary school teacher sets up this routine.

1. **Have the day's lesson in a TeachFX recording.** In this routine, the recording is where Claude reads the lesson that you taught.
2. **Give one spoken brief.** The elementary teacher establishes the whole routine by speaking a single brief to Claude.
3. **Set the time.** In the example, the routine runs every school day at four. That hour is this teacher's schedule, and yours is up to you.
4. **Leave for the day.** Claude carries out the routine while you are away. The teacher in the example can be driving home while it happens.

Each run produces two things. First comes the coaching: after reading the lesson from the TeachFX recording, Claude tells you what worked and what to adjust. Second comes a draft of tomorrow's lesson plan, with supports for English language learners already built in.

Because the brief defines a recurring routine, Claude repeats the same work on each school day at the scheduled time.